**Q: What is the Claude Partner Network for, and has Anthropic put money behind it?**

Anthropic said it built the Claude Partner Network for two purposes: to help any partner build a Claude practice, and to assist customers in finding qualified partners to bring Claude into their businesses. In announcing the network's reseller program, Anthropic stated that it has committed $100 million to support partner training, dedicated technical support and shared marketing. The network includes resellers, who sell Claude and hold the commercial relationship, and services partners, who help customers deploy and build with Claude. Many partners do both.